**Dream (Claude Dreams API)**

A dream is an asynchronous job in the Claude API's Dreams API. It reads a memory store together with past sessions, and it then writes a reorganized version of that memory store. Because the job is asynchronous, its progress is checked separately by fetching the dream with `GET /v1/dreams/{dream_id}`. The Dreams API is in research preview, so request and response shapes may change without the deprecation period that stable endpoints get.